**Pull request description: stop nudging Managed Agents sessions that paused at their budget**

*Problem.* Our worker for Claude Managed Agents answered every `session.status_idled` webhook with a "please continue" `user.message` event. For sessions paused at their budget, each of those requests returned a 400. Such a session resumes only after its budget is changed or removed.

*Cause.* The idle webhook covers several situations: a pending tool approval, a pending custom tool result, a wait for the next message, and a budget pause. The old code looked for the reason on the session object, which has no `stop_reason` field.

*Change.* The Python handler below receives the event from `client.beta.webhooks.unwrap()`. Our helper `latest_idle_stop_reason` lists the session's events and returns `stop_reason` from the newest `session.status_idle` event. The other two helpers are ours as well.

```python
data = event.data
match data.type:
    case "session.budget_reached":
        open_budget_request(data.session_id)
    case "session.status_idled":
        if latest_idle_stop_reason(data.session_id) != "budget_reached":
            route_to_input_queue(data.session_id)
```

*Notes for reviewers.*

- `session.budget_reached` is the dedicated signal that a session hit its budget and paused. It fires at most once per budget value, so it will not repeat as a reminder. Duplicate deliveries remain possible and are filtered on `event.id` upstream.
- In multiagent sessions, a child thread stopped by the cap sends `session.thread_idled`. When the entire session pauses, `session.status_idled` also fires and the stream's `session.status_idle` event shows `stop_reason: budget_reached`.
- If another thread is waiting on a tool ask, the ask outranks the cap at the session level. The idle branch then routes the session to the input queue, which is why the budget request is opened from the dedicated event.